The `user.define_outcome` event defines an outcome for a session in Claude Managed Agents (beta). An outcome is an iterate loop graded against a rubric, so the agent goes on revising its work with the rubric as the standard. A grader performs the evaluation. The client can follow that evaluation through the events whose names match `span.outcome_evaluation_*`.